An unexpected empty item sits ahead of the weather call in the replies that a solar panel installer's scheduling tool gets from `claude-opus-5-6`. The developer combs through the outgoing body for a setting that might have switched it on and finds none.

This matches Anthropic's Claude Messages API tool loop example. Its request bodies for `claude-opus-5-6` have just four top-level fields: `model`, `max_tokens`, `tools` and `messages`. The first response nonetheless begins with a `thinking` block whose text is empty, followed by the `tool_use` block that calls the function:

```json
[
  { "type": "thinking", "thinking": "", "signature": "EosnCkYICxIMMb3L" },
  { "type": "tool_use", "id": "toolu_01T1x1fJ34qAmk2tNTrN7Up6",
    "name": "get_weather", "input": { "city": "San Francisco" } }
]
```

The scheduling tool should locate the call by its `type`, and send the `thinking` block back in the follow-up, where it is required during tool use.